Kofi is starting a Go command-line tool that summarizes server logs for his operations team. He wants Claude to write the summaries and needs the exact module path, so that what he fetches and what he imports agree.

The Anthropic Go SDK for the Claude API lives at a path ending in `/v2`. A fresh module with the SDK added looks like this:

```bash
mkdir claude-quickstart && cd claude-quickstart
go mod init claude-quickstart
go get github.com/anthropics/anthropic-sdk-go/v2
```

The import in `main.go` repeats the full path, suffix included:

```go
import "github.com/anthropics/anthropic-sdk-go/v2"
```

In code, the package goes by the name `anthropic`, so Kofi creates his client with `client := anthropic.NewClient()`. After adding the request and the printing code to `main.go`, he launches the program from the module directory:

```bash
go run .
```